**Q: Does the math-olympiad plugin use the same settings whichever Claude model runs it? I assumed any differences would be about saving money.**

The settings do differ by model, but cost isn't the reason. The math-olympiad skill, a Claude Code plugin for competition math with adversarial verification in the anthropics/claude-plugins-official repository, has a reference file called `model_tier_defaults.md`. It scales parameters across three tiers: Haiku, Sonnet and Opus. The file says outright that "Budget is not the constraint." It names two real constraints. One is diminishing returns, meaning that more voters (verifiers voting on a proof) stop helping past a point. The other is the asymmetric noise floor: the file regards Haiku verifiers as individually less reliable, and concludes that the right response is "width not depth."